**Worked example: pricing extraction jobs on Claude Haiku 5.5**

Claude Haiku 5.5 has two price tiers, selected by prompt length. Prices are per million tokens (MTok). A prompt of up to 100,000 tokens costs $0.10 / MTok for input and $0.50 / MTok for output. A prompt over 100,000 tokens costs $0.50 / MTok for input and $2.50 / MTok for output.

*Job A: 1,000 requests, each with a 20,000-token prompt and a 1,000-token output.* These fall in the lower tier. Input totals 20 MTok, or $2.00. Output totals 1 MTok, or $0.50. The job costs $2.50.

*Job B: 100 requests, each with a 200,000-token prompt and a 10,000-token output.* The totals match Job A at 20 MTok in and 1 MTok out, but the upper tier applies. Input costs $10.00 and output $2.50, for $12.50 in all.

*Batching.* The Batch API takes 50% off both input and output for Claude Haiku 5.5, so Job A drops to $1.25 and Job B to $6.25.

*Caching.* Prompt caching has separate rates for writing content to the cache and reading it back. For prompts up to 100,000 tokens, Claude Haiku 5.5 charges $0.125 / MTok for a 5-minute write, $0.20 / MTok for a 1-hour write, and $0.01 / MTok for a read. Above 100,000 tokens, the rates are $0.625, $1, and $0.05 in the same order. In the lower tier, a 10,000-token 5-minute write costs $0.00125, and one read of those tokens costs $0.0001.

Token counts taken from Claude Haiku 4.5 should not feed these sums directly. Claude Haiku 5.5 uses a newer tokenizer, which counts the same text as approximately 30 percent more tokens.